**Q: I assumed Fax.Plus in Claude only handles the faxes themselves and has nothing for an address book. True?**

That assumption is mistaken. Fax.Plus, the cloud-based fax plugin in the Claude marketplace, lists six tools for contacts and contact groups.

For individual contacts, the tools are:

- `create-contact`
- `list-contacts`
- `delete-contact`

For contact groups, the tools are:

- `create-contact-group`
- `list-contact-groups`
- `delete-contact-group`

The two sets follow the same naming pattern, with a create, a list and a delete tool in each. The list tools use plural names, and the create and delete tools use singular names. The Fax.Plus listing places these six alongside its tools for faxes, files, the outbox, users, members, numbers and tokens.